A podcast-editing app shows users a "spent so far" meter for its show-notes agent. The developer has been timing jobs and multiplying by guessed rates, and the meter never matches the moment a job stops.

On Claude Managed Agents (beta), the session object already holds the numbers. It carries its `budget`, the hard spend cap, and a `usage` object. `usage.list_cost` is the consumed list cost, meaning consumption priced at public list rates and reported in whole cents. `usage.active_seconds` is the running time on which runtime cost is priced, and when concurrent threads are active at the same moment, that overlap counts once.

The meter should tolerate a reading slightly over the limit. On a session paused at `budget_reached`, `usage.list_cost` sits at or a fraction past `max_list_cost`, because the request that crossed the cap ran to completion before the pause.